Before building an activity feed for a property-maintenance dispatcher, a developer wonders how many database tables it takes to store notices about agent sessions, environments and scheduled deployments. One is enough, because every Claude Managed Agents webhook payload (beta on the Claude API and Claude Platform on AWS, header `managed-agents-2026-04-01`) has the same structure.

```json
{
  "type": "event",
  "id": "whe_9d5c1f7e...",
  "created_at": "2026-03-18T14:05:22Z",
  "data": {
    "type": "session.status_idled",
    "id": "sesn_01XYZ...",
    "organization_id": "8a3d2f1e-...",
    "workspace_id": "c7b0e4d9-..."
  }
}
```

Two fields appear at both levels. The top-level `type` is `"event"`, while `data.type` says what happened. The top-level `id` identifies the event, while `data.id` identifies the resource, here a session. `created_at` records when the event occurred, and `data` also holds `organization_id` and `workspace_id`. The resource itself isn't included, so fetch it by ID for any further detail.